A management consultant is drafting a workshop for executives who think adopting AI means buying a tool and handing out logins. He would like a short statement from a real company that started by changing how it works.

The team at CRED, the Indian fintech platform that uses Claude, supplied one in Anthropic's customer story. It said its approach to AI was to rethink its core workflows "to create a flywheel of faster research and decision-making cycles, driving higher-quality execution." A flywheel here is a cycle that builds its own momentum. The sentence puts the parts in order: the core workflows are rethought, research and decisions move faster, and execution improves in quality. The consultant can quote it as the CRED team's own description of its approach, alongside the context that CRED needed faster development cycles with financial-services quality standards.